**Multilingual Claude on Amazon Bedrock or Microsoft Foundry**

*My team reaches Claude through Amazon Bedrock, and a sister team uses Microsoft Foundry. I assumed non-English support was limited to a few models outside Anthropic's own API. True?*

That assumption is wrong. Multilingual support is available for all models through the Messages API on Amazon Bedrock, Amazon Bedrock (bedrock-runtime), Claude Models on Google Cloud (Google managed), and Microsoft Foundry. Both of your teams are covered. The difference to know about concerns APIs rather than models: on those four platforms, the Messages API is the only API listed for multilingual support. Managed Agents is listed alongside it on the Claude API, Claude Platform on AWS, and Claude Models on Google Cloud (Anthropic managed).